**`--wait` and `--timeout` in the QuickDesign CLI**

`--wait` makes the QuickDesign CLI block in the foreground on a long-running job. Passing `--wait -o ./out.mp4` polls the job and downloads the result in one step. The cap on waiting is set with `--timeout <ms>`, in milliseconds. In this foreground mode the default cap is 15 minutes for video and 30 minutes for upscale jobs and batches.

```
quickdesign video generate ... --wait -o ./out.mp4
```